The GitHub MCP Server used by the Observability Agent, a Claude Agent SDK recipe in Anthropic's claude-cookbooks repository, reaches GitHub through Docker. In the architecture diagram, the server leads to a Docker container, and the container leads to the GitHub API. Docker is also how the agent makes its connection to the MCP server. The relevant Mermaid edges are:

```
GitHub --> Docker[Docker Container]
Docker --> API[GitHub API]
```

Here `GitHub` is the node for the GitHub MCP Server.